**Checklist: shipping a request with several Claude betas to more than one cloud**

Run through these items when hand-built requests carry more than one beta name and are sent to several platforms that serve Claude. A beta name is the identifier that opts a request into an experimental feature. The names `feature1`, `feature2` and `feature3` below are placeholders.

1. **Join the names into one header.** The form `anthropic-beta: feature1,feature2,feature3` is the one to use on Claude Platform on AWS, Claude in Microsoft Foundry, Claude Models on Google Cloud (Anthropic managed) and Claude Models on Google Cloud (Google managed). All four take beta names in `anthropic-beta`, as the Claude API does.

2. **Look for code that emits the header repeatedly.** The Claude API reads every `anthropic-beta` header it receives, so these three lines equal the single comma-separated header there:

```http
anthropic-beta: feature1
anthropic-beta: feature2
anthropic-beta: feature3
```

3. **Don't treat a passing Claude API test as proof for Google Cloud.** Claude Models on Google Cloud (Google managed) reads only one `anthropic-beta` header and ignores the rest. The betas named in the ignored headers don't take effect.

4. **Identify which Amazon Bedrock API is being called.** Claude in Amazon Bedrock, on `bedrock-mantle` endpoints, takes names in the `anthropic-beta` header. The InvokeModel API reads them from the request body and not from a header.

5. **For InvokeModel, build an array.** Each name is its own element of `anthropic_beta` in the body, so the comma-joined string from item 1 is not the form to use:

```json
"anthropic_beta": ["feature1", "feature2"]
```